An `auto` denial in Claude Managed Agents (beta) occurs when the server, evaluating a tool call under the `auto` permission policy, judges it high-risk. The agent then gets an error tool result with `is_error` set to `true` and this content:

```text
Permission to use {tool_name} has been denied.
```

The session continues to run after the denial, and your client has no way to override it.